An asset file of 25 MiB would have been over the limit before Claude Code 2.1.333, when uploads of this kind were capped at 20 MiB per file. That release lifted the maximum to 32 MiB, which brings such a file within range. The limit in question applies to asset uploads through Claude Code's Artifact tool.